**Q: I just came across Model Builder in the Claude marketplace and I'm trying to work out what I'd actually get. What comes with it?**

The Model Builder plugin for Claude includes six skills and one further component. The skills are:

- `3-statement-model`, which fills out Income Statement, Balance Sheet and Cash Flow Statement templates
- `audit-xls`, which checks a spreadsheet for formula errors
- `comps-analysis`, which builds comparable company analyses
- `dcf-model`, which creates Discounted Cash Flow models
- `lbo-model`, which completes Leveraged Buyout templates
- `xlsx-author`, which writes a .xlsx file to disk

Alongside them is a component named `model-builder`, which builds models live in Excel from a ticker and an assumption set.